**Q: Retry failed Claude tasks at higher effort: quality boost or not? Anything hidden in the math?**

Adopt it to save money, and don't count on better quality. The technique runs every task at a low effort level (`output_config.effort`, on Claude models that support it), then re-runs at a higher level only the tasks that a test, checker or validator marks as failed. In Anthropic's coding runs it matched or only slightly beat the pass rate of using the higher level throughout. The real gain was paying a little over half as much.

Two items belong in your accounting besides the failed cheap attempts. One is the cost of the checker itself. The other is time: wall-clock time doubles on failed tasks because they run twice.